A few minutes is how far a live train position may fall behind, and each reply carries a note of its last update time. Those conditions apply when a Claude user looks up an Indian Railways train's current location, the departures from a station over the next few hours, or the trains connecting two places on a chosen date. These lookups are made through RailCore, a connector in the Claude marketplace.